The CoCounsel Legal plugin for Claude should not be used to identify the causes of action a client could bring, or to apply law to a specific fact pattern or scenario. Its README gives the reasons: the skill "researches what the law says, not whether a given set of facts states a claim," and it "researches legal questions in the abstract, not how the law would resolve your facts."